# Migration Q&A: asking for input on a 2026-07-28 MCP connection

**My MCP server calls `server.elicitInput` inside a tool. Why does it error on a modern connection?**
That call is a request from server to client, and a 2026-07-28 (modern-era) connection does not allow such requests. It is a legacy-era pattern. The `collect_elicitation` preset in the MCP Inspector's test servers uses it and errors on a modern connection too.

**What should the tool do instead?**
Use multi-round tool results (MRTR), the modern replacement. The tool returns `input_required` in place of a final result, and the elicitation is embedded in that response.

**Is MRTR limited to elicitation?**
No. The embedded request can be an elicitation, a sampling request, or `roots/list`.

**How does the answer get back to the tool?**
The client answers the embedded request and retries `tools/call`. Each retry uses a new JSON-RPC id, and the cycle ends when the call reaches `complete`.

**Does every embedded request prompt a person in the Inspector?**
Not always. In the Inspector's test server `test-servers/configs/mrtr-showcase-http.json`, the `mrtr_roots` tool embeds `roots/list`, and configured roots supply the answer with no modal shown.

**Which unusual round shapes can I observe?**
The same server offers `mrtr_edge`, whose first round carries only `inputRequests` and whose next round carries only `requestState`. It also offers `mrtr_empty`, which finishes after a single elicitation round with an empty result containing neither `content` nor `structuredContent`.

**What happens if a tool keeps returning `input_required`?**
`mrtr_loop` demonstrates this case. The tool never completes, and the client's `MRTR_MAX_ROUNDS` limit is what stops the exchange.